**Starting a Claude Code project from scratch**

The **New project** dialog creates a Claude Code project (public beta) from scratch:

1. In a browser, go to claude.ai/code/projects/browse. In the desktop app's Code tab, select **Projects** in the left sidebar, in its **More** menu, or in the tabs of **Your library**.
2. Select **New project** or **New**.
3. Fill in the dialog.
4. Click **Create project**.

Scope the project to one stream of work you'll keep adding to, such as everything it takes to keep one API under its latency target.